**`tool_result` and `user.custom_tool_result`**

`tool_result` and `user.custom_tool_result` both deliver the output of a custom tool, meaning a tool that the developer defines, back to Claude. They belong to different APIs. `tool_result` is a block that a Messages API application includes in its next request after receiving a `tool_use` block. `user.custom_tool_result` is an event in Managed Agents, sent as the reply to an allowed call that arrived as an `agent.custom_tool_use` event.